`trigger` and `pause_after_compaction` sit together in one `compact_20260112` edit when threshold compaction, the automatic context summarization beta of the Claude Messages API, is used to track a token budget. The Python SDK client counts each pause and stores the response as an assistant message:

```python
response = client.beta.messages.create(
    betas=["compact-2026-01-12"],
    model="claude-opus-5-6",
    max_tokens=16000,
    messages=messages,
    context_management={
        "edits": [
            {
                "type": "compact_20260112",
                "trigger": {"type": "input_tokens", "value": TRIGGER_THRESHOLD},
                "pause_after_compaction": True,
            }
        ]
    },
)

if response.stop_reason == "compaction":
    n_compactions += 1
    messages.append({"role": "assistant", "content": response.content})
```

This check misses a pause in which safeguards block the summary, because the stop reason is then `refusal`.